**One grant instead of one per channel**

Samuel supports a university department whose staff keep opening new Slack channels. Each time, he adds another line to a storage bucket's permissions so that Claude can read the shared course material.

A Claude Tag Google Cloud identity connection can grant a role to all of an organization's agents at once, an agent being Claude's identity in one Slack channel. On the OIDC provider in the workload identity pool, Samuel maps `attribute.org` from `assertion.tenant`; the token's `tenant` claim carries the organization ID. He then grants the IAM role to this principal set:

```text
principalSet://iam.googleapis.com/projects/123456789/locations/global/workloadIdentityPools/claude/attribute.org/<your organization ID>
```

He substitutes his project number for `123456789`, his pool ID for `claude`, and his organization ID. The provider's attribute condition still decides which tokens are admitted: a condition listing exact subjects refuses each new agent until its subject is added.